**We support both manual token retries and server-side fallback. Does my renderer need separate logic for the block that got cut off by the refusal?**

The same logic covers both: take the incomplete block off the screen. With Resumable Messages (beta on the Claude API, header `resumption-2026-10-08`), that fragment is dropped on either handoff path.

When you retry on another model with the refusal's resumption token, the other model never sees the incomplete block. When server-side fallback handles the switch, the incomplete block doesn't stay in `content`, although the complete blocks from the model that refused do stay. Leaving the fragment visible would show users text that is no longer part of the turn.